**Which Go release covered Google-managed data controls and compliance reviews?**

Working with compliance review cases, notices and items from Go became supported on 2026-11-24. Google-managed data controls arrived that day as well, applying both to user profiles and to Google Cloud projects. A developer checking whether an installed copy of the Anthropic Go SDK includes these features should compare it with version 2.15.0, the release that introduced them.